**`aws-external-anthropic` as the SigV4 service name**

`aws-external-anthropic` is the service name used to sign the example request for Message Batch results on Claude Platform on AWS. The signing scheme is AWS SigV4, enabled through curl's `--aws-sigv4` option. The access key ID and secret access key go in `--user`, and the session token is sent in the `x-amz-security-token` header:

```bash
--aws-sigv4 "aws:amz:$AWS_REGION:aws-external-anthropic" \
--user "$AWS_ACCESS_KEY_ID:$AWS_SECRET_ACCESS_KEY" \
-H "x-amz-security-token: $AWS_SESSION_TOKEN"
```